# Streaming watchdogs and the body idle timeout in Claude Code

Claude Code aborts a streaming model response that goes quiet, so a dead connection fails instead of hanging. Two of its four timers are called watchdogs. The event-level watchdog fires when no response events parse, and it runs on every provider. The byte-level watchdog fires when no bytes arrive on the wire, and it covers only certain connection types. A third timer, the body idle timeout, aborts when no bytes arrive, counting the wait for response headers. The fourth, the first-byte deadline, fires when response headers never come.

Each watchdog has a switch. `CLAUDE_ENABLE_STREAM_WATCHDOG` controls the event-level one and `CLAUDE_ENABLE_BYTE_WATCHDOG` controls the byte-level one; `1` forces the watchdog on and `0` forces it off. A switch works only within the connections its watchdog already covers, so `1` cannot bring byte-level monitoring to Google Cloud's Agent Platform or Microsoft Foundry. Setting the byte-level switch to `0` turns off the first-byte deadline as well.

One variable, `CLAUDE_STREAM_IDLE_TIMEOUT_MS`, sets how long both watchdogs wait. Anything under 5 minutes is raised to 5 minutes, and the byte-level watchdog accepts at most 30 minutes. From Claude Code v2.1.328 on, a value above 5 minutes lengthens the body idle timeout too, up to 30 minutes.

The body idle timeout has its own switch, `API_FORCE_IDLE_TIMEOUT`: `0` disables it, and `1` enables it for every provider. The watchdogs run independently of this switch. A stream with the body idle timeout disabled is still aborted at a watchdog's threshold unless that watchdog is raised or disabled too.